**I've shipped a few Zoom RTMS integrations and I'm reviewing the Zoom plugin for Claude. From memory, its complete example requests 720p H.264 of whoever is speaking, at 25 frames per second. Is that accurate?**

Yes, that matches. The `video` block of the `mediaParams` example in the partner-built Zoom plugin's RTMS reference (in Anthropic's knowledge-work-plugins repository) reads:

```javascript
video: {
  codec: 7,         // H.264
  resolution: 2,    // HD 720p
  fps: 25,
  data_opt: 3       // Single active speaker
},
```

Codec 7 is H.264, resolution 2 is HD 720p, `fps` is the literal frame rate of 25, and `data_opt: 3` selects the single active speaker stream. The codec choice agrees with the plugin's rule for RTMS video, which is to use H.264 when fps is above 5 and JPG or PNG when fps is 5 or lower.